Some things are awkward to put into words: an error shown on screen, a schema drawing, the look of a UI design. In those cases, add the picture to the Claude Code conversation and ask about it directly. Claude can look for the cause of an error in a screenshot, discuss how to change a database schema, or suggest CSS and HTML from a mockup. This use of images in Claude Code extends to multiple images within the same conversation.